Building and triggering complex workflows that run in AppFolio is one of the jobs that users can hand to Claude through a connector in the Claude marketplace. Creating reports and presentations is another, along with deep data analysis. These capabilities are claimed in the marketplace listing for the connector, which is called AppFolio Realm-X.